Stopping a long-running Claude Code agent from acting can be done with a single file: while `./AGENT_STOP` exists, every tool call is halted. The script that enforces this rule is the kill switch hook, stored at `.claude/hooks/kill-switch.sh` in the `claude-code-config` directory of Anthropic's repository anthropics/cwc-long-running-agents. Like the other hooks there, it is an example implementation meant to be copied into a project and adapted.